Each brokerage that buys a real-estate CRM gets its own build of the assistant, with a hand-trimmed list of actions to keep requests small. Maintaining dozens of lists has become a weekly chore.

Tool search on the Claude API fits this case. The developer leaves the agent's own core tools always loaded and marks the added definitions `defer_loading`, which places them behind tool search instead of loading them all. In Anthropic's triage test on Claude Sonnet 5 (August 19, 2026, prompt caching on), this held cost at $0.55 to $0.56 per run for totals of 7, 17, 52, 102, 252 and 502 tools, about 45% less than loading everything at 502.

No run in that test called the tool search tool or a deferred tool. The CRM's assistant does use its catalog, so the team has to measure cost and accuracy on its own tasks.